**Letting work continue after you close the app**

If a task needs to keep running once Claude Desktop is closed, start it in the Code tab as a cloud session by choosing a cloud environment in the environment selector. Work carries on in the background while the app is shut. You aren't billed separately for compute; what the session uses is counted against the limits of your subscription plan.